Priyanka runs a podcast studio and wants a list of every session she recorded in January 2025, without caring about hours or minutes. For this kind of request, the Zoom REST API does not need a full timestamp. According to the API Architecture guide in the Zoom plugin's rest-api skill, some endpoints, the recordings list among them, take date-only parameters written as `YYYY-MM-DD`: four-digit year, two-digit month, two-digit day. Her January query sets `from` to the first day and `to` to the last:

```bash
GET /v2/users/me/recordings?from=2025-01-01&to=2025-01-31
```

The path uses `me`, the keyword that a user-level OAuth app must use in place of a user ID. The date-only form applies to some endpoints only; other Zoom time fields use the ISO 8601 date-and-time formats.